**Beta token** on an MCP tunnel's page in claude.ai is one of three signs of a research preview tunnel; the others are a **Beta** badge and the lack of a **Connect tokens** section. For such a tunnel, the Claude Enterprise steps for correcting a wrong domain or ID apply only on release 3.0.0 or later. An install on an earlier release follows **Upgrading from research preview** or contacts its Anthropic account team.